An edit to the Claude IP allowlist has a delayed effect on a Claude Enterprise MCP tunnel client that is already connected. Anthropic checks a tunnel client's address when the client connects, so the edit takes effect at that client's next connection. The next connection happens within 24 hours. Until then, the connected `tunnel-client` is not yet subject to the edited list, so do not expect it to react the moment the change is saved.